**My MCP server only needs to supply background info, such as a database schema and some API docs. Nothing gets changed. Should I write tools for that?**

Resources are the closer match. In the Model Context Protocol (MCP), resources are passive data sources that give read-only access to information used as context. File contents, database schemas, and API documentation are all typical resource content, and common uses include retrieving documents, accessing knowledge bases, and reading calendars.

Control is the other difference to consider. Resources are controlled by the application, whereas tools are functions that the model calls and the server runs. For data that the AI application should read and supply as context, expose it as a resource.